**Which dependencies should I look at upgrading before we roll out Claude Opus 5.6?**

Two kinds matter: your Claude SDK and anything that sits between your code and the API.

For the SDK, the constant for Claude Opus 5.6 comes with the latest version, so update to get it. When that update crosses into a new major version, you also have to migrate to API version `2026-10-21`.

For a framework or gateway, find out whether it adapts requests according to the model ID. If it does, confirm that your release recognizes `claude-opus-5-6`. A release that doesn't know the ID might reject it, or might send settings that Claude Opus 5.6 rejects.